To see which images a Helm upgrade of a Claude Enterprise MCP tunnel would use, render the verified chart with your values before applying anything. Stop if any `image` in the output lacks a digest that was verified or built for the new release. The rendering is done by `helm template`, run in the directory containing `values.yaml`, with the verified version and digest in the placeholders:

```bash
helm template mcp-tunnel \
  oci://us-docker.pkg.dev/anthropic-public-registry/charts/tunnel:<chart-version>@<chart-digest> \
  -n mcp-tunnel \
  -f values.yaml > rendered.yaml
```